`ALLOWED_AGENT_IDS` is the allowlist setting of the Managed Agents MCP server (TypeScript) in anthropics/claude-quickstarts, and it limits callers to the Claude Managed Agents it names. With it set, `list_agents` fetches exactly those agents and nothing else, while `get_agent` and `create_session` refuse any other `agent_id`. Every tool that takes a `session_id` retrieves the session first and refuses unless that session's agent is listed; the check runs before the send, interrupt, archive or stream. A refusal reads "not available through this server" whether or not the ID exists.